Fallback is configured, Claude's reply says it can't assist, and yet no second model was tried. One explanation on the Claude API is the kind of decline. Fallback is the retry for requests that a safety classifier declined, which arrive with `stop_reason: "refusal"`. When the decline is simply part of the answer's wording, it's a decline in ordinary text, and that kind doesn't set off fallback.